# Decision guide: setup script or SessionStart hook in Claude Code?

Claude Code has two mechanisms for preparing a cloud session. A setup script is a Bash script attached to a cloud environment. A SessionStart hook is a command declared in a settings file. Four questions settle which one a task belongs in.

**Is the task about the machine or about the project?** Toolchains and CLI tools that aren't pre-installed provision the VM, so they go in the setup script. Project setup that should happen both in the cloud and locally, such as `npm install`, goes in a SessionStart hook.

**Does it need to run on a laptop?** Setup scripts run in cloud sessions only. SessionStart hooks run in local and cloud sessions.

**Does it need to run every time?** The setup script executes before Claude Code launches and is skipped when a cached environment exists. The hook executes after launch, on every session, resumed ones included. This matters for services: the environment cache is a filesystem snapshot that carries over packages, Docker images, and files, but it loses running processes. Pull images in the setup script, then start the database or `docker compose up` stack per session with a hook or by asking Claude.

**Where will it be configured?**

| Mechanism | Location |
| - | - |
| Setup script | The environment dialog at claude.ai/code |
| Setup script for a shared environment | The **Cloud environments** admin page |
| SessionStart hook | A settings file such as the repository's `.claude/settings.json` |

A SessionStart hook placed in the user-level `~/.claude/settings.json` stays on your machine and won't run in a cloud session.